SEP-1686, titled Tasks, is a Model Context Protocol (MCP) proposal created on 2025-10-20. It introduced the task primitive, which lets a client send a request now and fetch its result later using a task ID. One of its design decisions was that clients generate those task IDs and servers do not assign them. The proposal has Final status and is preserved as a historical record of the experimental tasks feature shipped in the `2025-11-25` specification. Later protocol changes are not reflected in it, and the draft specification moves tasks into the `io.modelcontextprotocol/tasks` extension (SEP-2663).